A museum's ticketing kiosk software is written in an old in-house language with nothing more than a basic HTTP client. Its maintainer wants to start a long-running agent that drafts exhibit captions, and has to assemble every request header himself.

Claude Managed Agents is in beta, so each request to one of its endpoints must carry a beta header, the header that gives access to features before they become part of the standard API. In a raw HTTP request, he sends:

```http
anthropic-beta: managed-agents-2026-04-01
```

Sending it once at setup is not enough, because the header belongs on every Managed Agents request. There is one exception to keep in mind: when the documentation page for the particular feature being called gives different header instructions, those instructions take precedence. Had he been able to use the SDK or the `ant` CLI, the header would have been set for him.